A technical writer who maintains a docs site set Claude Code to skip the "ready to proceed?" step after planning. She likes the speed, but she sometimes used that dialog to begin the implementation with a clean slate, and she wonders what she gave up.

Her setup is a `PermissionRequest` hook, a shell command that answers permission requests, matched to `ExitPlanMode`, the tool Claude calls after presenting a plan. When it approves, Claude Code leaves plan mode and returns to whichever permission mode was active before plan mode began. Where the dialog would have been, the transcript reads "Allowed by PermissionRequest hook". The trade-off is that approval by hook always continues the current conversation. Clearing context and starting a fresh implementation session is something the dialog can do and the hook can't.